**Scope of workspace-level 30-day retention**

The 30-day retention setting for a workspace lets an organization with legacy zero data retention (Legacy ZDR) use Covered Models, the Claude models that require such retention, in that workspace. It covers the workspace's requests to every model, not only Covered Models. Other workspaces in the organization keep Legacy ZDR. In the default workspace, the setting can also cover requests from people who didn't choose a workspace.